**I'm updating a user profile, so I send a `user-profiles-` beta header when marking ZDR eligibility, correct?**

Not for this request. To mark an end customer as eligible for zero data retention (ZDR) with `POST /v1/user_profiles/{id}`, the `anthropic-beta` header must carry `platform-efs-attestation-2026-11-05` and no beta whose name starts with `user-profiles-`:

```text
anthropic-beta: platform-efs-attestation-2026-11-05
```

In the Anthropic SDK and the CLI, call the beta method and pass that beta yourself. The response shows the mark in the profile's `policy_attestations` field. To read the mark later, retrieve the user profile with the same beta header.